At a public library, a catalogue assistant built on Claude Sonnet 5.5 answers "do you have this title?" by calling a search tool. The lookup is routine, and measurements show that it is still too slow at `low` effort, so the developer wants Claude to begin without reasoning first.

Claude Sonnet 5.5 (`claude-sonnet-5-5`) turns off up-front thinking on the Messages API through the value `"between_tools"`. In the Python SDK, the request includes:

```python
model="claude-sonnet-5-5",
thinking={"type": "between_tools"},
```

Two conditions come with it. First, the model takes this value only at `high` effort or lower, so the request's effort level has to stay in that range. Second, the response isn't guaranteed to be free of thinking blocks: progress updates still arrive in that form. The assistant's display code should therefore expect thinking blocks alongside text and tool calls.